A postdoc has three options for a first binder design run: the workstation under her desk, a cloud instance, or jobs queued across the institute's whole cluster. She asks where to begin.

The guide for Binder Gauntlet, a skill in Anthropic's `anthropics/life-sciences` marketplace, tells her to start with what it calls Route A: Claude Code and the `binder-gauntlet` skill running on a GPU machine she controls. That machine can be a workstation, a cloud instance in her own tenant, or an interactive session on a cluster node. The authors give their reason: "We developed and tested the method on this setup, so use it for your first run." They also advise beginning with one session, one GPU and a fixed time budget. Her workstation qualifies if its GPU is suitable, and batch submission to the cluster can wait.